**`run_tool(block.name, block.input)` wrapped in `try` for each `tool_use` block**

This call executes one tool that Claude requested, where `run_tool` is the application's own dispatcher. A Python loop on the Claude API makes it once per `tool_use` block in `response.content`, each time within its own `try`. A failure becomes an error result, and the remaining calls in that response still run.

```python
for block in response.content:
    if block.type == "tool_use":
        try:
            result = run_tool(block.name, block.input)
            tool_results.append({"type": "tool_result", "tool_use_id": block.id,
                                 "content": json.dumps(result)})
        except Exception as exc:
            tool_results.append({"type": "tool_result", "tool_use_id": block.id,
                                 "content": str(exc), "is_error": True})
```